The session-token-rejected state is what Claude Code shows for a claude.ai connector when a `401` comes from claude.ai rejecting your session token. A `401` from a remote Model Context Protocol (MCP) server you haven't signed in to flags that server as needing authentication, but this case is handled differently. The connector isn't flagged, because re-authorizing the connector can't fix your login.